**The `tags` object on Compliance API remote sessions**

`tags` is a field that the Claude Compliance API returns for each remote session (a session served by the remote endpoints, such as Cowork in the cloud). It holds labels, such as a cost code, that a user set on a session they own and that isn't in a project. Tags are available to eligible Claude Enterprise organizations. Both `GET /v1/compliance/apps/sessions/remote` and `GET /v1/compliance/apps/sessions/remote/{session_id}/messages` include the object, and its format matches a chat's `tags` object.

```json
"tags": {
  "cost_code": "CC-4410"
}
```